`ConfigChange`, `InstructionsLoaded`, and `DirectoryAdded` are Claude Code hook events, each with its own `matcher` field to filter on. `ConfigChange` uses the configuration source: `user_settings`, `project_settings`, `local_settings`, `policy_settings`, or `skills`. `InstructionsLoaded` uses the load reason: `session_start`, `nested_traversal`, `path_glob_match`, `include`, or `compact`. `DirectoryAdded` uses how the directory was added: `slash_command` or `register_repo_root`.

```json
{
  "hooks": {
    "ConfigChange": [
      {
        "matcher": "project_settings",
        "hooks": [
          { "type": "command", "command": "/path/to/on-config.sh" }
        ]
      }
    ]
  }
}
```